A junior analyst named Devon is writing an investment memo, and his manager has one rule: any claim attributed to an industry expert must be traceable to the exact words that person said. Paraphrases with no origin get struck out.

The Guidepoint plugin in the Claude marketplace speaks to that rule. According to Guidepoint's listing, Claude pulls verbatim excerpts, meaning word-for-word passages, from more than 100,000 compliance-reviewed expert interview transcripts. The listing also says every source transcript is linked inline, so the link sits next to the excerpt it supports. Guidepoint presents this as the route to "verifiable, trusted data." Devon can quote the passage Claude returns, and his manager can follow the inline link to the transcript it came from and check the wording there.